**I have a region in my environment variables, another in my AWS profile, and sometimes one passed in code. Which does the Bedrock client in the `anthropic` Python SDK 1.x pick?**

The value passed in code wins. `AnthropicBedrock` and `AsyncAnthropicBedrock` look for a region in this order:

1. the `aws_region=` argument;
2. the `AWS_REGION` / `AWS_DEFAULT_REGION` environment variables;
3. the region configured for the boto3 session or `aws_profile`.

In your setup, calls that construct the client with `aws_region=` use that region. The others use the environment variable, and the profile's region applies only when neither of the first two supplies one. If all three come up empty, 1.x raises `ValueError` when the client is constructed.